**Q: How do I make Google Cloud trust only my repository when the Claude Security GitHub Action signs in?**

Tie the trust to the repository's numeric ID, `<repo-id>`. For the Claude Security Plugin's action, create a Workload Identity Pool with a GitHub provider whose issuer is `https://token.actions.githubusercontent.com`. Use this attribute mapping:

```
google.subject=assertion.sub,attribute.repository_id=assertion.repository_id
```

In the provider's attribute condition, test `assertion.repository_id` against `<repo-id>`. Next, create a service account, and on it grant `roles/iam.workloadIdentityUser` to this principal set:

```
principalSet://iam.googleapis.com/projects/PROJECT_NUMBER/locations/global/workloadIdentityPools/POOL/attribute.repository_id/<repo-id>
```

The command `gh api repos/OWNER/REPO --jq '.owner.id, .id'` prints the owner ID and then the repository ID.